**Doesn't the enterprise-devops example ship a single MCP server that handles all its DevOps work?**

It ships three. The `enterprise-devops` plugin, the made-up advanced example in the plugin-structure skill of Anthropic's plugin-dev plugin for Claude Code, bundles three custom MCP servers, and each has its own job. The Kubernetes server handles cluster operations, the Terraform server handles infrastructure provisioning, and the GitHub Actions server handles CI/CD automation. Their code lives in separate folders under `servers/`, named `kubernetes-mcp`, `terraform-mcp` and `github-actions-mcp`. The example's scaling notes tie this split to performance, citing separate MCP servers for parallel operations.